**I called create once and now see two user profiles for the same customer. Did I break something?**

A timeout is a likely cause. The Anthropic SDK can retry a request that times out, so a single call to create a user profile (the record for one end customer on Claude Platform) can leave you with two. Keep the ID that the response returns, as in this Python SDK call:

```python
client = anthropic.Anthropic()

profile = client.user_profiles.create(
    access_type="passthrough",
    external_user_details={"reference_id": "cust-42b7e9", "country": "US"},
)

print(profile.id)
```

Store `profile.id` on your customer record and send only that ID on the customer's requests. The other profile is harmless, and you can delete it.